An operations manager reviewing last month's outages finds everything marked simply open or closed. She can't tell a patched problem still under watch from a finished one, or a live effort from a forgotten thread.

The `ONCALL.md` policy template in Anthropic's On-Call Kit defines four incident states in two pairs. The open pair is `active` and `stale`. The closed pair is `mitigated`, meaning the fix is in and people are still watching, and `resolved`, meaning done. The template says to keep those two closed states distinct.

`stale` is the one most easily misread. It means "this looks abandoned: fixed-but-never-closed, or genuinely dropped." It is a nobody's-watching alarm and not a closure, so a `stale` incident counts as open in her review. Claude never changes any of these states; it uses them when deciding what to report.